A wedding-planning service runs a lead agent that hands venue, catering and florist research to separate helpers. Its developer worried that a helper might pause for sign-off somewhere the app was not looking, and sketched a loop to check each helper in turn.

That loop is unnecessary in a Claude Managed Agents multiagent session (beta, header `managed-agents-2026-04-01`). Each subagent runs in its own thread, a context-isolated event stream. When one needs the client for a tool approval or a custom tool result, the request is cross-posted to the primary thread. Watching the session stream is therefore enough to catch every such request. Each cross-posted request carries `session_thread_id`, which identifies the originating thread, so the app can show whether the florist or the caterer helper is waiting. A call that the server denies under the `auto` permission is not cross-posted; it appears only on that subagent's own thread stream.